Finding no saved Claude request for a callback isn't enough to reject it. The person may be finishing a sign-in that your own product began, so check those flows too. In the beta feature that lets users sign up with Claude while adding your connector, only a value that fits neither source sends the browser to your own error page, the same destination used when the callback's `iss` is absent or incorrect. The value being looked up is the returned `state`.